**Hi! I'd love to keep this to one pull request and one apply: flip deletion protection off and remove our Claude Tag channel together. Doable?**

One apply can't do both. The Anthropic Terraform provider reads `deletion_protection` on `anthropic_beta_claude_tag_slack_channel` from state, not from your configuration. Until an apply has recorded `false`, state still holds `true`, and the plan that removes the channel fails no matter what your file says.

Split the work. Start by applying this change to the resource block:

```hcl
deletion_protection = false
```

Remove the channel in a later apply. Removal from Claude Tag includes the channel's sessions and memory and can't be undone. The Claude Tag API is in beta and available only to Claude Enterprise organizations.